**Having Claude act as you on sites where you're already logged in**

For Claude to work inside your existing logged-in sessions, it needs access to your browser's login state, and the tool that shares that state is the Claude in Chrome extension. Claude Desktop's built-in browser doesn't share it, because its profile is kept apart from your personal browser. When the job is building or testing your app, or using a site where your identity isn't needed, the right tool is that built-in browser: the Code tab's Browser pane.